A test engineer at a furniture retailer checks her chatbot's replies by comparing them with expected text character by character. Good answers keep failing because one says the same thing in fewer words and another adds a helpful sentence.

Grading with a model as judge suits this problem, and the Claude Cookbook's retrieval augmented generation (RAG) guide of July 2, 2024 shows it in use. The judge receives a generated answer and a reference answer and returns a true or false verdict. In the recorded run, the judge, Claude 3.5 Sonnet, graded on substance rather than wording. It marked differently phrased, shorter and more detailed answers correct when they held all critical information from the reference and did not contradict it. Acceptance of extra detail was not guaranteed, though: one answer was marked false for an added claim that the reference did not support.